Every night, a batch script at a podcast network tags new episodes by topic with the help of an earlier Claude version. Its author intends to switch to Claude Haiku 5.5. Noticing that Claude Opus 5.6 and Claude Sonnet 5.6 carry a different version number, he wonders whether his model got upgrade instructions at all or was folded into another model's document.

Claude Haiku 5.5 has a document to itself. The Claude Haiku 5.5 migration guide is part of the Claude Platform documentation and serves developers who are moving to that model from previous Claude versions. It is one of four migration guides for the latest Claude models, and it is not shared with any other model. He should open it before editing the tagging script, and he can check the API overview whenever he needs detailed specifications.